A pet-sitting marketplace plans a small back-office tool for keeping a record per user on the Claude side: add one, look one up, browse them all, edit one, remove one. It runs on Claude Models on Google Cloud (Anthropic managed).

User profiles cover four of those five actions. Create, retrieve, list and update are supported on this platform. The docs don't list delete here, so the remove button shouldn't be promised on the assumption that it works.

How the calls are sent matters too. They need either the latest SDK client or the organization-level base URL, because older clients fail. Several old clients, Python before 2.3.0 among them, send these calls to the workspace URL instead. The team upgrades its client first, or calls the organization-level base URL directly when an upgrade has to wait.